OpenTelemetry logging (OTEL) and Anthropic's Compliance API overlap for Cowork and Claude Code but meet different needs. OTEL streams per-event telemetry to infrastructure you run as activity occurs. The Compliance API retrieves retained per-session transcripts from Anthropic after the fact. OTEL can capture prompts and responses too, yet Anthropic recommends the Compliance API for session content. The two share organization and user identifiers, so their records can be joined.